Every few months, the lead developer of a sports-news app guesses when her models might go away by adding a year or so to each release date in a shared calendar. The app uses Claude Haiku 4.5 for match headlines and a larger Claude model for long recaps.

The guesses can be replaced with published commitments. Claude Platform's Model deprecations page gives the lifecycle status and the retirement commitment of every Claude model, so one visit covers both of her models:

https://platform.claude.com/docs/en/about-claude/model-deprecations

Lifecycle status says where a model stands, and the retirement commitment says how long it is promised to last. For Claude Haiku 4.5, the status is Active (legacy) and retirement comes not sooner than October 15, 2026. She can copy that entry into the calendar and look up the recap model in the same place.